Users who start signing in from their company's Identity Provider and arrive at claude.ai when they wanted Claude Console are hitting a current limitation. It affects Console organizations whose single sign-on settings are shared with a Team or Enterprise plan organization. Where the provider allows bookmarks, an administrator can add one pointing to platform.claude.com/login?sso=true and name it "Claude Console," so that people reach Console through SP-initiated login. The unsupported path is called IdP-initiated login.